Answering "where's my parcel?" requires a camping-gear retailer's agent to reach a fulfillment system, and the developer has a Python function for that lookup.

On a self-hosted worker for Claude Managed Agents (beta, Claude API and Claude Platform on AWS), decorate the async function with `@beta_async_tool` and return it from the `tools` factory (Go: `ToolsFunc`), which receives the session's `AgentToolContext`:

```python
from anthropic import beta_async_tool
from anthropic.lib.environments import EnvironmentWorker
from anthropic.lib.tools.agent_toolset import beta_bash_tool

@beta_async_tool
async def get_order_status(order_id: str) -> str:
    """Look up an order in the internal fulfillment system by order ID."""
    return f"Order {order_id}: shipped"

worker = EnvironmentWorker(
    client,
    environment_id=environment_id,
    environment_key=environment_key,
    tools=lambda env: [beta_bash_tool(env), get_order_status],
)
```

Here `client` is an `AsyncAnthropic` client. Without a factory, the worker serves the standard agent toolset. A custom factory must name every tool that the agent can call, since the worker answers nothing else. This one serves bash and the lookup only.